**BAA: the authority on covered Claude API features**

An organization's signed Business Associate Agreement (BAA) is the official source of truth for which Claude API features are covered under HIPAA readiness. This holds whether it was accepted in the Claude Console or arranged through sales. Three resources are checked alongside it before protected health information (PHI) goes through a feature:

- The HIPAA Implementation Guide shows covered features and gives detailed configuration and compliance requirements.
- The feature eligibility table shows whether each listed feature is eligible for HIPAA readiness.
- The PHI handling guidelines address features that restrict where PHI can appear.